**Telling readers why a command exists and how to call it**

Someone opening a Claude Code slash command file can learn two things from its embedded HTML comment: the reason for the command and the way to invoke it. The reason covers the problem solved, the use cases, and when the command should or should not be used; it goes under PURPOSE. The basic syntax covers the invocation pattern (such as `/command-name arg1 arg2`), which arguments are required or optional, and the defaults; it goes under USAGE. Both headings are specified in `documentation-patterns.md` of the plugin-dev plugin's command-development skill.